# Who Does What When an MCP Feature Is Retired: Questions and Answers

These answers follow SEP-2596, the Model Context Protocol (MCP) feature lifecycle policy created on 2026-04-17. A SEP is a reviewed proposal to change the specification, and a Deprecated feature is one marked for retirement but not yet Removed.

**Do I have to be a maintainer to propose retiring a feature?**
No. The SEP process lets any contributor propose a deprecation. The same openness covers proposing an extension of the timeline or the restoration of a feature.

**Who can sponsor my proposal?**
A Maintainer or a Core Maintainer.

**My product needs another six months with a Deprecated feature. Can a maintainer simply move the date?**
Changing the committed timeline takes a SEP. Apart from carrying out the removal itself, every change to a deprecation or removal requires one, whether it lengthens the timeline, shortens it, or returns the feature to Active.

**Who approves?**
The Core Maintainers, always under the governance decision process. Their remit has four parts: approving deprecation SEPs, approving extension or restoration SEPs, approving expedited removals (windows shortened for an active security risk), and deciding removals during release preparation.

**Can anyone overrule them?**
Lead Maintainers keep veto authority over each of those four, as they do over all Core Maintainer decisions.

**Where do SDK maintainers come in?**
Their part belongs to the deprecation stage, which SDKs implement through the SDK Tiering System of SEP-1730. When the feature is finally removed from the specification, the policy adds no further requirements for them.